`next_page` is the cursor in a list response from the Claude Admin API's Workload Identity Federation (WIF) endpoints for service accounts, federation issuers and federation rules. Its value goes into the `page` query parameter of the following request. Page size comes from `limit`, which ranges from 1 to 100 and defaults to 20. The list of a rule's workspaces does not use this scheme and returns the full set in one response.

```json
{
  "data": [{ "id": "fdrl_...", "name": "gha-deploy", "...": "..." }],
  "next_page": "..."
}
```